# How to run a second Claude Code account with its own web search setup

Claude Code keeps all settings, session history, and plugins under one configuration directory, `~/.claude` by default. Pointing `CLAUDE_CONFIG_DIR` at another path gives a second account a directory of its own.

**1. Define an alias for the second account.** On macOS, Linux or WSL, add this to your shell profile:

```bash
alias claude-work='CLAUDE_CONFIG_DIR=~/.claude-work claude'
```

Running `claude` still uses `~/.claude`, while `claude-work` uses `~/.claude-work`, so the two accounts run side by side.

**2. Know where else the variable works.** The shell, user settings, and managed settings can all set `CLAUDE_CONFIG_DIR`. Project and local settings cannot, because Claude Code ignores it there. Inside a settings file, give an absolute path such as `/home/you/.claude-work`.

**3. Choose the search model.** WebSearch is the tool that searches the web. In local sessions on v2.1.349 or later, `CLAUDE_CODE_WEB_SEARCH_MODEL` picks the model that runs those searches and summarizes the results. It accepts an alias such as `sonnet`, a full model ID, or `inherit`, which means the model that requested the search. A model blocked by the `availableModels` setting is ignored.

**4. Adjust how fast searches replenish.** Each session has a WebSearch limit, and `CLAUDE_CODE_WEB_SEARCH_REFILLS_PER_HOUR` (v2.1.290 or later) is its refill rate in calls per hour. Interactive terminal sessions default to `100`. Non-interactive sessions default to `0`, which means no refill. Use plain digits, as any other spelling reads as unset.

**5. Launch with both values.**

```bash
export CLAUDE_CODE_WEB_SEARCH_MODEL="sonnet"
export CLAUDE_CODE_WEB_SEARCH_REFILLS_PER_HOUR="200"
claude-work
```